**`max_tokens=1` with a prefill on `claude-opus-4-5-20251101`**

`max_tokens=1` ends a response after a single token, which fits a one-letter answer. On `claude-opus-4-5-20251101` (Claude Opus 4.5, deprecated on Anthropic-operated platforms), it pairs with a prefill, a closing `assistant` message that stops just before the letter so that Claude writes the letter first. This Python request returns the `text` value `C` and the `stop_reason` value `max_tokens`. Longer answers call for a higher limit.

```python
message = anthropic.Anthropic().messages.create(
    model="claude-opus-4-5-20251101",
    max_tokens=1,
    messages=[
        {
            "role": "user",
            "content": "What is Latin for ant? (A) Apoidea, (B) Rhopalocera, (C) Formicidae",
        },
        {"role": "assistant", "content": "The answer is ("},
    ],
)
```